Zero dropped blocks says little if the turn kept after compaction never held any thinking. A Python test of Claude API compaction (beta) on a model that runs the preserved-thinking prefix check, such as Claude Fable 5.1, therefore confirms that the retained turn includes reasoning to preserve. The healthy result is one thinking block in that turn and none dropped on the next request. The count comes from summing over the content of the kept response, here called `second`:

```python
sum(block.type == "thinking" for block in second.content)
```